A marketing manager wanted to know which campaigns drove last quarter's sales, but getting the answer meant filing a ticket with the data team and waiting. When she finally had the numbers, her plan to show them moving over time became one more static slide. Anthropic named exactly these two problems when it announced Claude Dashboards and Claude Motion on October 8, 2026: questions about company data usually mean filing a ticket or writing SQL, and ideas that would land better in motion usually end up as static slides, so people wait or skip it. With these beta products she can ask for the dashboard or the animation itself and see how it was made. Each chart shows the query behind it, and each animation is built as code she can edit. Claude makes the first version, and she decides what gets shared.